The "Partial credit and penalty structure" check belongs to the grader-design group in `audit.md`, the audit checklist of the eval-audit-and-sweep skill in Anthropic's cwc-workshops repository. It applies when an eval's grader, the function that turns a model output into a score, awards partial credit or deducts points for extra steps, wrong tool calls or slow completion. Claude is told to check that the weights do not make a degenerate policy optimal, such as a policy of taking no action at all.